**Betas as part of the fallback credit request match**

Betas are included when Claude's fallback credit beta (`fallback-credit-2026-07-01`) compares a token-bearing retry with the refused request. Both requests should send the same ones. A beta present on only one side can fail the match, and the resulting message is the same one that a body difference produces:

```text
fallback_credit_token: request body (including render-shaping fields such as tool_choice/thinking) does not match the original refused request
```